**Error layering on the Zoom MCP server**

The Zoom MCP server, Zoom's hosted Model Context Protocol surface, can produce failures at two layers, as the zoom-mcp skill of the partner-built Zoom plugin for Claude explains. The first is the MCP protocol layer, with the error codes `-32001`, `-32602` and `-32603`. The second consists of underlying Zoom API-style permission or resource failures, which are surfaced through the MCP response. The skill keeps further detail in its `references/error-codes.md` file.